When an outage is business-critical, a faster path to Anthropic support exists for one group of Claude customers. Two conditions apply: the organization must be on a qualifying Enterprise plan, and the person asking must be an organization owner or admin. People who meet both conditions have prioritized options in the support messenger, the written channel that Anthropic uses for support alongside email.